**A build that breaks on URL filter code**

Kofi maintains an internal reporting tool written against a December 2024 alpha of the Anthropic Java SDK. After he raises the version, the code that handles the values appended to request URLs stops compiling. He also wants to remove old bulk jobs without hand-writing an HTTP call.

Both matters trace to Anthropic Java SDK 0.1.0-alpha.7, released on 2025-01-14. That version carried a breaking change: query params objects switched to using `QueryParams`. Query params are the key and value pairs in a request URL. Kofi updates his code to work with the `QueryParams` type. The same release added the message batch delete endpoint, so from 0.1.0-alpha.7 he can delete a message batch through the SDK and retire the idea of a separate HTTP call.